A generated report that lacks data or contains formatting errors is not a correct, useful result, and reviewers of Agent Skills record it as an output quality failure. If the problem is that Claude picked the wrong library or left out a validation step that the Skill called for, the Skill's directions were not carried out accurately. The name for that second dimension of pre-deployment evaluation is instruction following.